Priyanka maintains a design system and wanted a formatter to run after every file edit in Claude Code. She put the definition in its own JSON file inside the project's `.claude/` folder, started a session, and typed `/hooks`, the command that lists active hook configurations. Her entry wasn't there.

The location is the problem. Claude Code reads hooks from the `"hooks"` key of a settings file, and a project or user hook placed in a standalone file doesn't load. Only plugins load a separate `hooks/hooks.json`.

Her fix is to move the definition into `.claude/settings.json` under `"hooks"`. For a hook meant for all of her work, `~/.claude/settings.json` is the user-level file; `~/.claude.json` is a different file that holds app state. After saving, `/hooks` shows whether the entry loaded.